**Pólya's six moves in the math-olympiad plugin**

The math-olympiad plugin in Anthropic's claude-plugins-official GitHub repository is a competition math solver. Among its reference files is solver_heuristics.md, titled "Solver Heuristics (Pólya + Olympiad Practice)". It is written for solver subagents and collects the moves to try when the direct approach to a problem stalls. The file opens with six core moves taken from Pólya's "How to Solve It".

The first is to recall a related problem, meaning one with the same unknown or the same structure rather than the same problem. Covering points with lines, for example, has the same shape as covering lattice points with arithmetic progressions.

Specializing means solving n=3, n=4 and n=5 by hand, because the pattern is often the proof. The file adds a caution to test past the first nontrivial case, since n≤3 may be degenerate.

Generalizing goes the other way and rests on the inventor's paradox: a more ambitious problem sometimes has more structure and is easier. "Prove for all primes" might be harder than "prove for all integers" if the integer case has a clean induction.

Dropping a condition means relaxing one hypothesis and locating where the result becomes false. That location is often the key step, the point at which the condition is load-bearing.

Working backwards starts from the goal and asks what would imply it, then what would imply that. If the chain reaches something directly provable, the solver has the proof in reverse order.

The sixth move introduces an auxiliary element, something absent from the problem statement, such as a new variable, a reflection or a well-chosen function.